**Q: Once I agree to let HealthEx and Claude see my medical records, is that permission permanent?**

No, it's time-limited and reversible. While setting up the HealthEx connector for Claude, you give two separate authorizations. The first lets HealthEx access your records on your behalf for up to 1 year. The second lets Claude connect to that data, also for up to 1 year, in any conversations that access the HealthEx MCP server. You don't have to wait for either period to run out. You can withdraw your consent whenever you like, disconnect the HealthEx connector at any time, or do both.